Handing over at the end of his shift, an engineer at a salmon farm says the water-quality assistant's connection is repaired and unused tokens are gone. His replacement asks which temporary deployment settings still need putting back.

Two do, because the farm deploys its Claude Enterprise MCP tunnel with Argo CD. At the start of a tunnel domain or ID correction, an Argo CD team makes these changes:

- It turns off automated sync, because automated sync deploys each edit immediately.
- It records the value of `setup.skip`, then sets it to `false`.

The last step of the correction reverses both. After the unused credentials are revoked and any replaced connect token Secret is deleted, `setup.skip` goes back to the recorded value and automated sync is restored. The handover note should therefore include the original `setup.skip` value.